How much should a ski resort's engineering lead trust a coding agent's description of the lift-pass code? He plans a pricing change around the agent's summary, so a made-up function would cost him a day.

Claude's latest models start from a better position: they are less prone to hallucination, and their answers are more accurate and grounded in the code. Anthropic's prompting guidance, which covers Claude 4.6 and later models and Claude Haiku 4.5, offers a sample prompt to strengthen that behavior. The sample sits inside `<investigate_before_answering>` tags and closes with this rule:

```text
Never make any claims about code before investigating unless you are certain of the
correct answer - give grounded and hallucination-free answers.
```

The lead adds the tagged sample to the agent's prompt. The rule allows one exception, certainty of the correct answer. In every other case Claude is to investigate the lift-pass code first.